A Slack bot for a university library posts updates while an agent compiles a literature review from many sources. To tell when the big background job is doing something, the developer currently searches the agent's messages for words like "started" and "phase," and the bot breaks whenever the phrasing changes.

That background job is a workflow run, part of dynamic workflows in Claude Managed Agents, where the agent runs many agents in phases. Workflow runs have their own family of events, `workflow_run.*`, so the bot can match on event type and stop guessing from prose.

The primary way to receive a session's events in real time is the stream:

```
GET /v1/sessions/{id}/events/stream
```

The bot selects the events whose type begins with `workflow_run.`. The stream has no replay, so the bot also needs reconnection handling for dropped connections.